A data governance lead at a steel producer receives a proposal to add new equipment types to the company's plant model. He worries that some already exist under other names, and he wants a check that leaves the model untouched. The reviewer component of the Timebase Atlas plugin, listed on the Claude marketplace, checks a Timebase Atlas domain or library and reports findings without changing anything. The listing gives it three uses. One is before a change, asking whether a plan conflicts with or duplicates what already exists, which matches his concern. Another is after a change, so he can run reviewer again once the new types have been added.